**Q: Is there a version of the PR review crew where the agents' tools run in the cloud rather than in my CI job?**

There is, as a notebook. The pr-review-crew README in anthropics/claude-quickstarts points to "Unblocking Code Review with Claude Managed Agents" in the anthropics/claude-cookbooks repository, at `managed_agents/CMA_review_pull_requests.ipynb`. That notebook builds the same review steps natively on Claude Managed Agents, with each step's tools in the cloud sandbox. It differs from the quickstart's own `CREW_RUNTIME=managed` setting, which is only an adapter: that setting puts the model loop on Managed Agents while every tool keeps running in your own job.